The Python SDK's beta namespace, `client.beta.messages`, is where threshold compaction requests to the Claude Messages API are made. Threshold compaction is a beta feature that summarizes older context at a token threshold. The call passes the beta header in `betas` and the compaction edit in `context_management`, shown here with Claude Opus 5.6:

```python
client = anthropic.Anthropic()
messages = [{"role": "user", "content": "Help me build a website"}]

response = client.beta.messages.create(
    betas=["compact-2026-01-12"],
    model="claude-opus-5-6",
    max_tokens=16000,
    messages=messages,
    context_management={"edits": [{"type": "compact_20260112"}]},
)
```